"Why are we doing all these checks? Just run it," says a teammate watching the developer of a ski-resort concierge bot prepare the next eval round on Claude.

Cost asymmetry is the answer. Eval hill-climbing, which changes the app and re-runs a fixed eval each round, puts three gates ahead of the full pass:

- The premise probe, used when the round changes a config lever such as `effort`, runs one case to confirm the setting is accepted.
- The resolved-scope printout shows case count × reps × model × estimated cost for comparison with the approved plan.
- The canary, used before an unattended or expensive pass, compares one case's errors and latency with the baseline's.

Each gate spends at most one case. The pass they protect spends every case in the set, so skipping them saves little against what a wasted round costs.